A site reliability engineer has just joined a new team and needs to get oriented fast. He wants to know which problems are still unresolved, what caused them, and which systems are feeding data into the team's monitoring.

His team uses Sazabi, the AI-native observability and security platform, and its connector in the Claude marketplace covers both needs. Through the Sazabi connector, Claude can look up open issues and incidents together with their root-cause analysis, which is Sazabi's explanation of why a problem occurred. Claude can also explore the user's Sazabi projects, dashboards and connected data sources. The engineer can therefore ask Claude for the current open incidents and their causes, and then ask what projects, dashboards and data sources exist, all within the same conversation.